**The `agents/` directory of a Claude Code plugin**

`agents/` contains a Claude Code plugin's subagent definitions, written as Markdown files with YAML frontmatter. Every `.md` file in the directory loads automatically. Anthropic's `plugin-structure` skill shows a format with a `description` of the agent's role and expertise and a `capabilities` list of specific tasks, after which come the detailed agent instructions and knowledge.

```markdown
---
description: Agent role and expertise
capabilities:
  - Specific task 1
  - Specific task 2
---

Detailed agent instructions and knowledge...
```